The Claude 4 Invite Contest, a referral drawing for four months of Claude's Max plan, had an extra step for iOS users who won. They needed to cancel their App Store subscription first. Cancellation was required so that Anthropic could apply the free month credits that made up the reward.